**Briefing: GA4 Skills in the Claude marketplace**

GA4 Skills is a plugin listed in the Claude marketplace on claude.com, at https://claude.com/marketplace/plugins/ga4-skills. Its maker is Surendran B, and the listing carries the label "Anthropic verified." The "GA4" in the name is the short form of Google Analytics 4, the analytics product that the plugin's skills are about.

The plugin provides 11 skills, and they are intended for AI agents. In the listing's own words, these are "11 Google Analytics 4 skills for AI agents."

Seven areas of analytics work are named in the listing's description, in this order:

1. Accurate anomaly triage
2. Matched period comparisons
3. UTM attribution
4. AI referrals
5. Bot filtering
6. Ecommerce
7. Experiment impact

Two different counts apply to the plugin. The number of skills is 11, while the number of subject areas that the description names is seven.

The roles of the two parties named on the listing are also separate. Surendran B is credited as the one who made GA4 Skills, and Anthropic appears in the verification label. The descriptive wording, including the word "accurate" attached to anomaly triage and the word "matched" attached to period comparisons, is the listing's own characterization of what the skills cover.